# Troubleshooting: the code-review plugin leaves no review on a pull request

**Applies to:** a Claude Code GitHub Action workflow that runs the `code-review` plugin's skill with inputs like these:

```yaml
plugin_marketplaces: "https://github.com/anthropics/claude-plugins-official.git"
plugins: "code-review@claude-plugins-official"
prompt: "/code-review:code-review --comment ${{ github.repository }}/pull/${{ github.event.pull_request.number }}"
claude_args: '--allowedTools "mcp__github_inline_comment__create_inline_comment"'
```

**Check whether Claude skipped it on purpose.** With this skill, Claude passes over drafts and closed pull requests. It also skips any pull request that it judges not to need a review, such as an automated or trivial one, and any pull request that already carries a comment from Claude.

**Check where the branch lives.** In a public repository, a run started by a fork's pull request receives no secrets from GitHub. The review therefore runs only for pull requests whose branches belong to the same repository.

**Look for `--comment` in the prompt.** This flag is what delivers the review to the pull request. Expect one inline comment per issue found, or one summary comment if Claude finds no issues.

**Confirm that `claude_args` still names the comment tool.** Someone may have deleted the line after noticing that the skill's own `allowed-tools` frontmatter lists the same tool. The frontmatter is not enough: the MCP server that posts inline comments starts only when `--allowedTools` in `claude_args` includes `mcp__github_inline_comment__create_inline_comment`.

**Verify the plugin identifier.** The `plugins` input is written as `plugin-name@marketplace-name`. Take the marketplace name from that marketplace's manifest, because the repository URL does not define it.